**`AADSTS65001` in local Microsoft 365 connector sign-in**

`AADSTS65001` is the Microsoft Entra error for "admin consent required". When it appears during sign-in to the local Microsoft 365 connector in Claude Desktop on 3P, the Microsoft Graph delegated permissions on the local-mode app (the Entra app registered for this connector) were not admin-consented. Re-check admin consent for those permissions on that app registration.